**`forceLoginGatewayUrl` and the managed settings for Claude apps gateway**

`forceLoginGatewayUrl` belongs to the managed settings snippet that puts the Claude apps gateway URL on a developer's machine. The full snippet also contains `forceLoginMethod` and the opt-in `parentSettingsBehavior: "merge"`, and it is deployed whole to each device through MDM (mobile device management). Until that has happened, a developer can't reach the gateway from the `/login` command in Claude Code, even when the gateway is already up and serving. In the Google Cloud example this is the last deployment step, after the Cloud Run or GKE rollout.